User profiles for the Claude API work without identifying information about end customers, the customers who use Claude through your product or platform. Neither creating a profile nor using one obliges you to share who the customer is. Anthropic relies on the opaque ID that it assigns to each profile, which you send on every request made for that customer, to tell the customer's traffic apart from other traffic under your organization.